"Confirm Cleanup + Upgrade Posture" is step 5 of the Web Component View runbook in the Zoom plugin for Claude, which Anthropic's knowledge-work-plugins repository hosts. For a Zoom Meeting SDK app, it says to leave the meeting and release SDK resources cleanly, and to remove listeners and subscriptions during component or app teardown. On the upgrade side, it says to re-check the quarterly version enforcement windows before release updates.